To control what Claude is able to do by itself during a session, a developer lists the permitted tools at the moment the agent is created. Claude then uses those tools autonomously as the session proceeds. In Claude Managed Agents (beta), the place for this list is the `tools` array of the agent configuration, and the built-in tools become available by being specified there, for example with the entry `{"type": "agent_toolset_20260401"}`.